Preparing a briefing for her neighborhood association, Shirin Ndlovu wanted two things from Claude: a quick picture to help her grasp a budget question, and later a finished document to hand around. She wasn't sure whether these were the same feature. Anthropic's March 12, 2026 post draws the line. Artifacts are permanent tools and documents that Claude creates, designed to be shared or downloaded as more polished work. In-line charts, diagrams and visualizations, released in beta, have another job: Claude builds them to aid the user's understanding while it discusses the topic at hand. The picture that helps Shirin think through the budget is an in-line visualization, and the handout she means to share fits what artifacts are for.